**Q: Our build servers are still on Go 1.22. Will Anthropic's Go library for the Claude API work there, and what do I add to the project?**

You need a newer toolchain, because the Anthropic Go SDK requires Go 1.25 or later. After upgrading, add the module:

```bash
go get github.com/anthropics/anthropic-sdk-go/v2
```

Use the same path in your imports, `/v2` suffix included. The package name is `anthropic`, so you refer to it in code as, for example, `anthropic.NewClient()`:

```go
import (
	"github.com/anthropics/anthropic-sdk-go/v2" // imported as anthropic
)
```

With that in place, your Go application can call the Claude API through the SDK's client.